**An Owner who suddenly lost admin access**

Elena was an Owner at her consultancy until a colleague switched her role to "Custom" as part of a cleanup. The plan was for her to keep full admin rights through a custom role, but her administrative settings vanished.

The steps happened in the wrong order. On Claude Enterprise plans, Owner access (beta) gives a custom role all the admin permissions of an Owner, and it applies only to users who meet two conditions: their role is set to "Custom," and they are in a group assigned to that role. Changing an Owner's role to "Custom" removes their built-in Owner access, and Elena wasn't in the group yet.

Adding her to the group meets the second condition. For the remaining Owners, the colleague adds each person to the group first and changes their role afterward.